**What does Voyage AI actually do with `input_type` under the hood? I assumed it was just a label stored with the vector.**

It changes the text that gets embedded. When you set `input_type` on a Voyage AI embedding request, a special prompt is prepended to your input before the embedding is computed.

With `input_type="query"`, the prompt is `"Represent the query for retrieving supporting documents: "`. With `input_type="document"`, it is `"Represent the document for retrieval: "`.

For example, the query "When is Apple's conference call scheduled?" becomes "Represent the query for retrieving supporting documents: When is Apple's conference call scheduled?" You send only your original text and the parameter. Voyage AI is a third-party embeddings provider that you can use for retrieval with Claude, because Anthropic does not offer an embedding model.